# Post-incident review: tests failed because the model never changed

**Summary.** A team running structured outputs on Claude Opus 5.5 rewrote its test suite for a later model. The tests failed in staging because the requests were still served by a model numbered 5.5 or lower.

**The mistaken assumption.** The request carried a JSON schema, used a model alias in `model`, and enabled server-side fallback with `fallbacks: "default"`. The team expected one of these two settings to take the traffic to a newer model. Neither one moves a request with a schema from Claude 5.5 or earlier to a later model.

**What the tests checked.**

- The property-order tests followed the order in the general structured outputs schema rules. That order describes only models later than Claude 5.5. Claude Opus 5.5 writes properties in the order the schema lists them.
- The streaming tests followed the described behavior for streaming structured outputs and streaming strict tool calls (calls to tools with `strict: true`). Those descriptions, like the notes on strict tool inputs in streaming messages and fine-grained tool streaming, cover later models only.
- One test relied on the structured outputs note about citations with web search, which also leaves out Claude Opus 5.5.

**Fix.** A request with a schema reaches a later model in exactly two ways: the later model is named in `model`, or it is named in a `fallbacks` entry. The team chose the first and set this field in the request:

```json
{ "model": "claude-opus-5-6" }
```